**Q: An old internal wiki lists five mandatory variables for Workload Identity Federation with the Anthropic SDK, including service account and workspace. Accurate?**

Your wiki overstates it. The SDK's direct environment-variable path for Workload Identity Federation (WIF) activates on `ANTHROPIC_FEDERATION_RULE_ID`, `ANTHROPIC_ORGANIZATION_ID` and one of `ANTHROPIC_IDENTITY_TOKEN_FILE` or `ANTHROPIC_IDENTITY_TOKEN`. The other two play no part in activation, though each comes with a condition.

`ANTHROPIC_WORKSPACE_ID` is required whenever the federation rule is enabled for all workspaces or for more than one. It is optional when the rule is bound to a single workspace.

`ANTHROPIC_SERVICE_ACCOUNT_ID` is never required. Should you set it, the value has to be the `svac_...` ID of the service account that the rule targets, since the rule decides which account the token acts as.